A developer moved a résumé-review tool onto a dedicated area of the company's Claude Platform organization. The logs now show an opaque value, `wrkspc_01JwQvzr7rXLA5AGx3HKfFUJ`, and she can't tell whether calls still land in the catch-all area that the organization began with.

That catch-all is the default workspace. Every organization has one, and its ID uses the `wrkspc_` prefix like any other workspace ID, so the `anthropic-workspace-id` response header looks no different when a request resolves to it. The check is one call to the Admin API: she passes the ID from the header to the Get Workspace endpoint, authenticating with an Admin API key. The default workspace comes back with `"name": "Default"`.

The tool's own workspace-scoped key can't make this call, because Admin API endpoints don't accept keys scoped to a single workspace.